"It connected, so it passed," reads the test note for a book-club organizer. The lead developer wants the screens checked in order too.

A successful test-server run of sign-up from a connector, part of the signing in with Claude beta, starts with the server added as a custom connector and `&idp_hint=claude` appended to the authorization URL. After signing in with the test Claude account, the tester should see:

1. Claude's approval page.
2. The product's sign-up steps, if it has any.
3. The permission screen, where the person allows an OAuth client such as Claude.

The tester also confirms that the privacy policy and terms appeared before the account was created. Allowing access should return the browser to Claude with the connector connected. The run ends with removing the custom connector.